# How to give a Claude Managed Agents session access to Linear's MCP server

An MCP (Model Context Protocol) server exposes a third-party service's capabilities as tools. In Claude Managed Agents, the agent declares the server, and a vault holds the credential for it.

**1. Declare the server on the agent.** The `mcp_servers` array has no auth field.

```json
{
  "mcp_servers": [
    { "type": "url", "name": "linear", "url": "https://mcp.linear.app/mcp" }
  ],
  "tools": [
    { "type": "mcp_toolset", "mcp_server_name": "linear" }
  ]
}
```

**2. Obtain the right kind of token.** Hosted MCP servers such as `mcp.linear.app` typically expect an OAuth bearer token. The service's native REST API key belongs to a separate auth system.

**3. Store the token in a vault.** A vault is a store of credentials that Anthropic manages for you. It holds two categories: MCP credentials (`mcp_oauth`, `static_bearer`) and environment variables (`environment_variable`). This job needs an MCP credential. With `mcp_oauth`, the token is renewed automatically through the standard OAuth 2.0 `refresh_token` grant.

**4. Check the credential's `mcp_server_url` against the declared `url`.** The two are compared after normalization. Scheme and host are lowercased, and default ports and trailing slashes are removed, so `https://MCP.linear.app/mcp/` still matches. Changing the path, the subdomain, or using a non-default port breaks the match.

**5. Attach the vault when you create the session.** `vault_ids` can be set only at creation.

```json
{
  "agent": "agent_abc123",
  "environment_id": "env_abc123",
  "vault_ids": ["vlt_abc123"]
}
```